**How to generate one CAD variant with the design-space-explore skill**

In Anthropic's Claude for Manufacturing plugin, the design-space-explore skill has Claude work through confirmed parameter sets one variant at a time. The base model is the engineer's original CAD model, and each variant is derived from it.

1. **Look for an existing copy.** Search for a document with the same name and the same parameter values. One may remain from a partial batch, a re-run or a call that executed twice. If it exists, reuse it and record it in the manifest as `reused_existing` with its reference. A second copy is never created, since two documents for one variant leave the manifest unable to say which is authoritative.
2. **Open the base read-only.** This step and the next four follow the sequence in `adapt-prior-model.md`.
3. **Save as** the variant's new document, or its named configuration.
4. **Apply** the parameter values.
5. **Verify.** The model must have regenerated without error before the variant counts as successful. A silent failure can still yield a geometry, just not the one the parameters describe. The skill rates that as worse than an explicit failure, because nothing downstream knows to distrust it.
6. **Confirm that the base did not move.**
7. **State what was created** and its document reference as the variant completes, not only when the batch ends.

If verification fails, the batch continues. Self-intersecting geometry and features that fail to rebuild are routine at range extremes, for example a wall thin enough to intersect a rib, and the skill treats them as normal, not as bugs.

The base is never edited in place because the engineer keeps working from it. Re-running the skill cannot undo an accidental edit, as the input that the next run needs would already be gone.